**Which version and beta headers go with the Claude Tag call that lists a Bundle's domains?**

List Bundle Domains, a beta organization endpoint of the Claude API, accepts two optional headers. `anthropic-version` takes a string, and `anthropic-beta` takes an array of AnthropicBeta values. Anthropic's example request for this endpoint sets them as follows:

```
anthropic-version: 2026-10-21
anthropic-beta: experimental-claude-tag-2026-10-21
```

Both values carry the same date, 2026-10-21, but the beta value has the prefix `experimental-claude-tag-`. The example sends these two headers on `GET /v1/organizations/claude_tag/bundles/{bundle_id}/domains` alongside an `Authorization` header that carries the API key as a Bearer token.